**Worked example: converting a cell counter export to ASM**

A researcher has a cell counting export named `data.csv` and wants it in ASM, the Allotrope format produced by the instrument-data-to-allotrope skill in the Bio-Research plugin (Anthropic's knowledge-work-plugins repository).

First, identify the instrument. The skill lists five cell counting instruments with native parsers in the allotropy Python library, each named by a Vendor enum value:

| Instrument | Vendor enum | Files |
|---|---|---|
| Beckman Coulter Vi-CELL BLU | `BECKMAN_VI_CELL_BLU` | .csv |
| Beckman Coulter Vi-CELL XR | `BECKMAN_VI_CELL_XR` | .txt, .xls, .xlsx |
| ChemoMetec NucleoView NC-200 | `CHEMOMETEC_NUCLEOVIEW` | .xlsx |
| ChemoMetec NC-View | `CHEMOMETEC_NC_VIEW` | .xlsx |
| Revvity Matrix | `REVVITY_MATRIX` | .csv |

Only Vi-CELL BLU and Revvity Matrix are listed with .csv. The file's headers read "Sample ID", "Viable cells (x10^6 cells/mL)" and "Viability (%)", which fits the pattern the skill uses when it attempts to auto-detect Vi-CELL BLU, a CSV with a specific column order. Headers of "Sample", "Total cells/ml" and "Viable cells/ml" would have pointed to Vi-CELL XR, for which multiple export formats are supported.

Next, confirm support. The skill's reference calls `get_parser` inside try/except and treats an exception as "not supported":

```python
from allotropy.parser_factory import Vendor, get_parser

try:
    parser = get_parser(Vendor.BECKMAN_VI_CELL_BLU)
    print("Supported!")
except Exception as e:
    print(f"Not supported: {e}")
```

Finally, convert by passing the file name and the enum value to `allotrope_from_file`. The loop prints every supported vendor's name and value.

```python
from allotropy.parser_factory import Vendor
from allotropy.to_allotrope import allotrope_from_file

for v in Vendor:
    print(f"{v.name}: {v.value}")

asm = allotrope_from_file("data.csv", Vendor.BECKMAN_VI_CELL_BLU)
```